**Example API test sequence in the Zoom plugin testing guide**

The example API test sequence in the Zoom plugin's testing guide makes three calls in a fixed order: `createMeeting`, then `getMeeting(meetingId)`, then `deleteMeeting(meetingId)`. Each runs through `testAPICall`, the guide's helper that takes a test name and a function and logs whether the call passed or failed. The Zoom plugin is a partner-built Claude plugin in Anthropic's knowledge-work-plugins repository.

```javascript
// Run tests
await testAPICall('Create meeting', () => 
  createMeeting({ topic: 'Test' })
);
await testAPICall('Get meeting', () => 
  getMeeting(meetingId)
);
await testAPICall('Delete meeting', () => 
  deleteMeeting(meetingId)
);
```